**Requirements for installing desktop extensions**

Desktop extensions, which are local MCP servers packaged with MCPB, can be installed in the Claude desktop app when you're signed in to claude.ai. Your organization has a say as well: it can turn extensions off entirely or limit which ones you may install. With extensions turned off, **Extensions** doesn't appear in the app's settings.